**I added code that maps clicks from the zoomed crop back to the full page, and now clicks after a `zoom` land in the wrong spot. Why?**

That mapping isn't needed, so remove it. In the Claude API's browser use tool (`browser_toolset_20260801`), the `zoom` member leaves the coordinate frame untouched. Its `region` parameter is given in full-viewport pixels, and so are any coordinates that Claude emits after receiving the zoomed image.

Full-viewport pixels means the space of an ordinary full-viewport `screenshot`, with the origin at the top left of the rendered page. Treat a click that follows a zoom like any other click. One adjustment does still apply: if you resize screenshots to fit the image limits, scale coordinates back up by the inverse of that factor.